# Troubleshooting List Files in the beta Files API

These entries cover `GET /v1/files`, the List Files endpoint of the Claude API's beta Files API.

## Fewer files come back than were requested with `ids[]`

A request names ten IDs in the `ids[]` query parameter, succeeds, and returns eight objects in `data`. This is expected behavior. List Files leaves out, with no error, every ID that fails to resolve to a visible file, and deleted files fall into that group. Compare the `id` values in `data` with the IDs that were sent to learn which ones are missing. Duplicate entries are also collapsed, so a repeated ID counts once.

The missing files are not waiting on a second page. A response to an `ids[]` request is always a single page whose `next_page` is null.

## A batch of IDs is too large, or it is paired with paging

The `ids[]` list takes at most 100 entries after de-duplication, so split larger sets across several requests. Remove `page` and `limit` from such requests, since both are mutually exclusive with `ids[]`.

## The response has HTTP status 400

Read `error.details.error_code` in the response body. List Files can return four specific codes, each with status 400:

- `claude_code_key_creator_not_member`
- `cmek_key_disabled`
- `cmek_key_network_blocked`
- `organization_on_hold`

Because they share a status, only the code distinguishes them. The general HTTP errors of the Claude API can also occur on this endpoint, so a failure may carry none of the four.